**Q: What was in 2.17.0 of the Anthropic Ruby SDK? A teammate says it's where `organization_url_fetch_disabled` came from.**

Your teammate is right. Anthropic Ruby SDK (anthropic-sdk-ruby) 2.17.0, released on 2026-12-03, added the `organization_url_fetch_disabled` error code.

The release had one other feature: an analytics list of projects in the new projects experience. That list was added as a beta feature, so treat it as beta rather than as part of the generally available analytics methods. If you want either the error code or the beta projects list in your Ruby code, you need version 2.17.0 or later.